An escape-room chain describes a booking with a JSON schema that includes a `minimum` on the number of players. Its Python developer wrote a loop that deletes such limits before calling Claude, and with them goes any hint that a room needs two people.

The `anthropic` Python package has a helper for this. Structured outputs make Claude's response follow a JSON schema, but the Claude API doesn't support every constraint, `minimum` among them. `transform_schema()` moves those unsupported constraints into the field descriptions. Run it before the schema is sent:

```python
from anthropic import transform_schema

schema = transform_schema(booking_schema)
output_config = {"format": {"type": "json_schema", "schema": schema}}
```

Here `booking_schema` is the raw schema, and `output_config` goes to `client.messages.create()`. The function accepts a Pydantic model as well as a raw JSON schema. It makes no request: it returns the transformed schema, which can be edited if needed.